**I'm building my first failover layer for the Claude Messages API. When the backup model takes over, how much of the chat do I pass along: just the last question, or more?**

Pass along all of it. A router or fallback that moves a conversation from one Claude model to another should keep sending the whole history, including the thinking blocks (the model's earlier reasoning).

Take two Haiku versions as the example. A conversation handed from Claude Haiku 4.5 to Claude Haiku 5.5 keeps its reasoning. One handed from Claude Haiku 5.5 to Claude Haiku 4.5 contains thinking blocks that Claude Haiku 4.5 can't read, and the API removes those itself without returning an error. The full history is the right thing to send in both cases.